**An exception mid-task should not leave the desktop connected**

An error thrown while you iterate over messages skips any cleanup line written after the loop. For a TypeScript agent on the beta computer toolset, which lets Claude operate a desktop through a driver class you write, that would leave the driver open. The fix is to enclose the iteration in `try` and to release the driver from `finally` with `await desktop.close()`. Here `runner` comes from `client.beta.messages.toolRunner(...)`, and `desktop` is the driver passed in its `tools` array.

```typescript
try {
  for await (const message of runner) {
    console.log(message);
  }
} finally {
  await desktop.close();
}
```